**Library marketplace: three properties**

"Library marketplace" is the Claude Enterprise term for the plugin container that receives a Plugins API upload naming no marketplace. Three things characterize it. The organization owns it. Its source is `manual`, so its plugins are uploaded and not synchronized from Git. It does not exist from the start: the first upload directed to it creates it. An organization that has never uploaded anything there has no library marketplace yet.